The `parsed_output` property returned by `parse()` in the Claude TypeScript SDK has a static type that follows from how `jsonSchemaOutputFormat()` received its schema. This applies to structured outputs, where Claude's reply matches a JSON schema. Declaring the schema with `as const` makes TypeScript infer the type automatically. A schema that is imported or generated yields `unknown` instead.

```typescript
format: jsonSchemaOutputFormat({
  type: "object",
  properties: { demo_requested: { type: "boolean" } },
  required: ["demo_requested"],
  additionalProperties: false
} as const)
// response.parsed_output: { demo_requested: boolean } | null
```